**Timestamps in postmortems for the "Ship Your First Managed Agent" workshop: UTC, down to the second?**

Yes on both counts. The workshop sample in the anthropics/cwc-workshops repository includes a file of team conventions, `memory-seed/postmortem-conventions.md`, and its rule on time is short: "Times are UTC, written HH:MM:SS." A postmortem for the workshop's fictional e-commerce stack therefore gives each time in UTC as hours, minutes and seconds. A local time zone, or a time that stops at the minute, would not match the convention.